**`service_tier` and `speed` on `Usage`**

`service_tier` and `speed` are two fields of `Usage`, the token usage statistics type in the Claude Agent SDK for TypeScript. Each is limited to a short list of strings or `null`. The `service_tier` field takes `"standard"`, `"priority"` or `"batch"`, and the `speed` field takes `"standard"` or `"fast"`.

```typescript
// Fields of Usage
service_tier: "standard" | "priority" | "batch" | null;
speed: "standard" | "fast" | null;
```